Kenji coordinates volunteers for a community theater and wants animated graphics for the spring season. He finds a plugin in the Claude marketplace and assumes that being listed there means Anthropic guarantees how it behaves.

The Stewdio listing addresses this directly: "Only use plugins from developers you trust." The reason given is that Anthropic does not control which tools developers make available and cannot verify that they will work as intended or that they won't change. So the decision to add Stewdio, a plugin for creating motion graphics, brand assets and animations with Claude, rests on whether Kenji trusts its developer. The tools he sees listed, including ones such as `delete_file` and `write_xml`, come from the developer, and Anthropic cannot verify that they will stay the same.